**A dev on another team wants to try our Claude-in-Slack config script. Can I just DM her the key, or hardcode it so the repo runs out of the box?**

Do neither. The Claude Tag API (beta, Claude Enterprise only) uses an Enterprise Admin API key, which should not be shared or checked into source control. The key belongs to the organization and keeps working even after its creator leaves, so that person's exit won't neutralize a leaked copy.

The script doesn't need the key in its text. This Python SDK example reads it from the `ANTHROPIC_API_KEY` environment variable:

```python
client = anthropic.Anthropic()

workspaces = client.beta.organization.claude_tag.slack_workspaces.list()

for workspace in workspaces:
    print(f"{workspace.id}: {workspace.slack.workspace_id}")
```

Keys are created by your organization's primary owner.